**The life of one declined request: a timeline for Claude Fable 5.2**

This timeline follows a single Claude API call, made with the Anthropic Python SDK, that uses the beta server-side refusal fallback.

**Step 0: the choice.** Fallbacks are opt-in. A request to Claude Fable 5.2 that lacks the `fallbacks` parameter stops when it is refused, which is why `claude-fable-5-2` code should carry the parameter by default.

**Step 1: the client sends.**

```python
response = client.beta.messages.create(
    model="claude-fable-5-2",
    max_tokens=16000,
    betas=["server-side-fallback-2026-07-01"],
    fallbacks=[{"model": "claude-opus-4-8"}],
    messages=[{"role": "user", "content": "..."}],
)
```

**Step 2: Fable 5.2 declines on policy grounds.** If the decline comes mid-stream, it is billed at normal rates. A decline before any output is covered by its own billing rules, published under "How refusals are billed".

**Step 3: the API re-runs the request.** The same request goes to Claude Opus 4.8 inside the same call. The client is still waiting on its original call and sends nothing further.

**Step 4: Opus 4.8 answers.** The rescue is charged at the fallback model's own rates, and cache repricing is applied automatically.

**Step 5: the client reads the switch point.** The content includes one block of type `fallback` for each model that ran and declined this turn:

```python
for block in response.content:
    if block.type == "fallback":
        print(f"{block.from_.model} declined; {block.to.model} continued")
```

The attribute is spelled `from_`, with a trailing underscore. Sticky turns, which the fallback model serves without a marked switch, contain no such block.

**Where this timeline does not apply.** The Batches API rejects `fallbacks`. The parameter is unavailable on Amazon Bedrock, Vertex AI and Microsoft Foundry, and it is not listed for Claude Platform on AWS; on those platforms, register the client-side `BetaRefusalFallbackMiddleware` on the client.